# Worked example: one local and one remote MCP server in Python

Suppose an agent written with the Python Claude Agent SDK must read project files and also call a remote API. Both abilities come from Model Context Protocol (MCP) servers, which give an agent external tools. One `ClaudeAgentOptions` object holds the two servers:

```python
import os
from claude_agent_sdk import ClaudeAgentOptions

options = ClaudeAgentOptions(
    mcp_servers={
        "filesystem": {
            "command": "npx",
            "args": [
                "-y",
                "@modelcontextprotocol/server-filesystem",
                "/Users/me/projects",
            ],
        },
        "remote-api": {
            "type": "sse",
            "url": "https://api.example.com/mcp/sse",
            "headers": {"Authorization": f"Bearer {os.environ['API_TOKEN']}"},
        },
    },
    allowed_tools=[
        "mcp__filesystem__read_file",
        "mcp__filesystem__list_directory",
        "mcp__remote-api__*",
    ],
)
```

The `filesystem` entry is a stdio server, described by `"command"` and `"args"`. Before running the code, replace `/Users/me/projects` with a directory that exists on your machine. Two of this server's tools are approved by name: `read_file` and `list_directory`.

The `remote-api` entry is an SSE server. It has three keys: `"type"` set to `"sse"`, the server's `"url"`, and `"headers"` with a bearer token read from the `API_TOKEN` environment variable. The pattern `mcp__remote-api__*` approves every tool that it provides.

A TypeScript version keeps the inner field names (`command`, `args`, `type`, `url`, `headers`) and spells the outer options `mcpServers` and `allowedTools`.

As more servers join this configuration, the number of tool definitions grows, and they can fill a significant share of the context window. MCP tool search handles that case. It keeps tool definitions out of context and loads just the ones Claude needs on each turn. The options above contain no setting for it because tool search is on by default.